While writing an onboarding checklist for a parcel-locker company, an engineer needs to list every way its three codebases can tell a Claude API client who it is. The mobile backend is TypeScript, the reporting scripts are Python, and the depot software is C#.

For the SDK releases that first use API version `2026-10-21`, the credential options are these:

| SDK | Credential options |
|---|---|
| Python `anthropic` v2 | `api_key`, `auth_token`, `credentials`, `config`, `profile` |
| TypeScript `@anthropic-ai/sdk` v1 | `apiKey`, `authToken`, `credentials`, `config`, `profile` |
| C# `Anthropic` v13 | `ApiKey`, `AuthToken`, `ClientOptions.Credentials` |

Each row is a set of alternatives. A client holds just one entry from its row, because a key and a token now share the `Authorization` header. The checklist should therefore ask each team to pick a single option per client. Note that `config` and `profile` count as credentials in Python and TypeScript.